**Q: I thought `error` was mandatory on a failed download, so I fill in "unknown" when the browser stays silent. And aborted transfers need a separate type, right?**

Neither is the case in Claude's browser use tool (`browser_toolset_20260801`). A single type, `download_failed`, reports downloads that failed and downloads that were canceled. Its required fields are `download_id` and `url`. The `error` field is optional and holds the reason when the browser provides one, so with no reason available you can drop the placeholder and omit the field:

```json
{
  "type": "download_failed",
  "download_id": "dl-4",
  "url": "https://example.com/reports/q3.csv"
}
```

This entry sits in `state_changes`, the side-effects list inside the `browser_state` block of a successful tool result. It reuses the `download_id` that your application assigned to that download.